**A result can precede its call in a Managed Agents stream (Rust)**

Event order cannot be assumed for custom tools in Claude Managed Agents (beta): the server's answer sometimes appears before the request does. A client that executes every request on sight could then run a tool whose call is already answered. Two collections prevent that. On each `UserCustomToolResult`, put `custom_tool_use_id` in the set and delete it from the map, then skip any `AgentCustomToolUse` whose `id` is in the set.

```rust
// Allowed calls waiting for the server's confirmation echo.
let mut approved = std::collections::HashMap::new();
// IDs of calls that have a result.
let mut closed = std::collections::HashSet::new();

// On UserCustomToolResult(result):
approved.remove(&result.custom_tool_use_id);
closed.insert(result.custom_tool_use_id);
```